MCP servers attached to a Claude Managed Agents (beta) agent are contacted by Anthropic, never by the worker of a self-hosted sandbox. For a private server, such as one fronting an internal ticket system, you can use an MCP tunnel, which works with a cloud environment or a self-hosted sandbox. Tunnels are in research preview, require an access request, and are available only on the Claude API.